**Q: Getting a 400 from our Claude apps gateway. My `/v1/messages` body includes `amazon-bedrock-guardrailConfig`. Why is it rejected?**

That field triggers the rejection when the upstream has its own guardrail. The Claude apps gateway answers 400 when a `/v1/messages` request carrying an `amazon-bedrock-*` body field reaches a Bedrock upstream that has `guardrail` set, and `amazon-bedrock-guardrailConfig` is one such field.

The `guardrail` block is what an administrator adds to a `provider: bedrock` upstream in `gateway.yaml` to apply an Amazon Bedrock guardrail to every inference request on that upstream. It requires Claude Code v2.1.281 or later on the gateway server. Remove the `amazon-bedrock-*` fields from your request body and send it again.